**Is in-progress wording safe in a combined result?**

Phrases like "so far" need no cleanup when they come from a late result, since the Claude Messages API tells Claude that result's `status`. This matters for async tools after a response is left out of `messages`. The last `user` message allows one result per call, so interim output already there vanishes if a newer result simply overwrites it. The application writes a single block with the earlier output, the new output and the newer `status`, whether running or final. That rule applies when the existing block is a progress update sent by the application.